A warehouse software company lets shift supervisors review what its logistics agent has remembered. One saved note names the wrong loading dock and is also filed in the wrong folder. The developer's editing screen needs to fix the wording, the location, or both together.

A single endpoint covers all three cases in Claude Managed Agents memory stores (beta), which hold notes, called memories, that persist between sessions. `POST /v1/memory_stores/{memory_store_id}/memories/{memory_id}` modifies an existing memory identified by its ID. Send `content` to change the text, `path` to rename it, or the two fields in the same request. The Python SDK method is `client.beta.memory_stores.memories.update()`, shown here with memory `mem` in store `store`:

```python
client.beta.memory_stores.memories.update(
    mem.id,
    memory_store_id=store.id,
    path="/sites/north/docks.md",
    content="Refrigerated goods unload at dock 4.",
)
```